Cancel a Dream can be called on the Claude API with curl as a POST that has an empty body, indicated by `Content-Length: 0`. The request stops a `pending` or `running` dream, the asynchronous memory-store job of the research-preview Dreams API. `$DREAM_ID` holds the dream's ID and `$ANTHROPIC_API_KEY` is sent as a bearer token.

```bash
curl https://api.anthropic.com/v1/dreams/$DREAM_ID/cancel \
    -X POST \
    -H 'Content-Length: 0' \
    -H 'anthropic-version: 2026-10-21' \
    -H 'anthropic-beta: dreaming-2026-04-21' \
    -H "Authorization: Bearer $ANTHROPIC_API_KEY"
```